**`public_url` for a local Compose test of Claude apps gateway**

The `public_url` value in `gateway.yaml` is the external origin of Claude apps gateway, the self-hosted sign-in gateway for Claude Code, and the links used in the browser sign-in check come from it. For a local Docker Compose setup without an ingress, set it to localhost and restart the gateway:

```yaml
listen:
  host: 0.0.0.0
  port: 8080
  public_url: http://localhost:8080
```

Two more changes go with it. Add `http://localhost:8080/oauth/callback` as a second redirect URI on the identity provider's OAuth client, and substitute `http://localhost:8080` in the curl checks for the discovery document and the device authorization.